**Question:** We put some staff under `sessionRetentionHold`, so their Claude Desktop sessions are safe from auto-deletion, correct?

**Answer:** Not anymore. The key is deprecated: Claude Desktop on third-party (3P) stopped reading it at 12:00 PM Pacific Time on December 17, 2026. The app now deletes those users' idle sessions under whatever periods are set for them, and deleted sessions can't be recovered. Replace it now by changing `chatSessionRetentionDays`, `taskSessionRetentionDays`, and `codeSessionRetentionDays` for the same users, for example to `3650`. On a Claude apps gateway, and for devices before Claude Desktop 19.28495.0, use `coworkSessionRetentionDays` in place of `taskSessionRetentionDays`. Remove `sessionRetentionHold` only after the change has reached the devices of every user the hold covers.